**Extra input tokens on async tool results**

A developer who sends a long, multi-line test log as the delayed result of a slow tool call on the Claude Messages API should expect slightly more input tokens than the log alone accounts for. Each line of output in such a late result gains one or two tokens. They come from text that the API inserts when async tools are in use. The API also puts short text into results marked `status: "running"`, and that is counted as input as well. Nothing is required of the application, which neither supplies nor reads this text.